**Deciding whether a request suits Research Report Writer**

The Research Report Writer plugin, found in the Claude marketplace on claude.com, contains a component called research-report, and that component's description says when it applies. The questions below match a request against what the plugin's listing claims.

*What kind of document is wanted?* The description of research-report says to use it whenever someone asks for a report, briefing, literature review, comparison or fact check. A request for any one of these five falls within its stated purpose.

*Where should the evidence come from?* According to the same description, research-report answers a research question "with figures and quotes taken from the text of the sources." That suits a request in which numbers and quotations need to be drawn from the wording of the documents themselves.

*How long should the result be, and how should it cite?* The listing promises a short report in response to a question, and it places the source next to every figure. Someone who wants to trace a number to its origin is asking for the format that the listing describes.

*What comes with the plugin?* There are two parts. Alongside research-report sits Pagespool for MarkItDown, a connector whose listed destination is api.pagespool.com. Anyone reviewing which outside address the plugin reaches will find that one named on its marketplace page.